Marek sponsors a Model Context Protocol (MCP) proposal on behalf of his working group. It was presented five days before the soft freeze date, enough maintainers sound supportive, and he hopes to gather votes quickly and close early.

The Specification Enhancement Proposal (SEP) rules do not allow that. After the presentation, the sponsor opens a recorded vote lasting seven calendar days and links the record from the SEP's pull request. The vote stays open for the full seven days, and it must conclude before the soft freeze date, when the review window ends. Five days is not enough, so this vote cannot finish in time. A vote that cannot conclude before the review window closes is deferred to the next window.